**`visualize_conversation(messages)`**

`visualize_conversation` is a Python helper from the `utils.agent_visualizer` module that accompanies the Claude Cookbook's chief of staff example. It comes from the example's own utilities rather than from the `claude_agent_sdk` package. Given the messages collected during an agent run, it displays the conversation timeline as HTML in the notebook. The final demo calls it on the messages that `send_query()`, the example's agent wrapper, returns:

```python
from utils.agent_visualizer import visualize_conversation

visualize_conversation(messages)
```

For subagents, the timeline includes task descriptions and prompts.